`pending` and `gaps` are two fields in `history-import-status.json`, the status file that Claude Desktop 4.16336.0 and later keep during a migration from a cloud provider to Claude Enterprise. `pending` lists steps that haven't run, and `gaps` lists steps that couldn't migrate everything they found. Both use Claude's step names, such as `sessions`, `projects`, `scheduledTasks`, `memory`, `skills`, `plugins`, and `extensions`.